# Worked example: audio plus a Japanese transcript in Zoom RTMS

Suppose an app wants meeting audio and a Japanese transcript from Zoom RTMS, the interface that sends media data from Zoom's server to a client. The numbers below come from the RTMS data types reference in the Zoom plugin (`anthropics/knowledge-work-plugins`, `partner-built/zoom-plugin`).

First, look up the flags in `MEDIA_DATA_TYPE`:

| Name | Value | Constant |
|---|---|---|
| AUDIO | 1 | 0x01 |
| VIDEO | 2 | 0x01 << 1 |
| DESKSHARE | 4 | 0x01 << 2 |
| TRANSCRIPT | 8 | 0x01 << 3 |
| CHAT | 16 | 0x01 << 4 |
| ALL | 32 | 0x01 << 5 |

Flags are joined with bitwise OR, so this app needs:

```
1 | 8 = 9
```

Audio with video would instead be `1 | 2 = 3`, and all media is the single value `32`.

Next comes `MEDIA_CONTENT_TYPE`, which names the form of the data. Transcript and chat use 5 `TEXT`. The other entries are 0 `UNDEFINED` (the default), 1 `RTP` for real-time audio/video, 2 `RAW_AUDIO`, 3 `RAW_VIDEO` and 4 `FILE_STREAM`.

Last is the language. `RTMS_TRANSCRIPT_LANGUAGE` defaults to 9, `LANGUAGE_ID_ENGLISH`, so Japanese has to be selected as 20, `LANGUAGE_ID_JAPANESE`. The enum lists 37 languages alphabetically, from 0 Arabic to 36 Vietnamese; among them are 14 German, 16 Hindi, 21 Korean, 25 Portuguese and 28 Spanish. The value -1, `LANGUAGE_ID_NONE`, means none/auto-detect.